**Which tool configs stop working on Claude Opus 5.6?**

*Agent uses computer use on Amazon Bedrock in one deployment and the MCP connector in another. What needs changing from Opus 5.5?*

Two setups that Claude Opus 5.5 accepts return a 400 error on Claude Opus 5.6.

- **Computer use on Amazon Bedrock:** the `computer_20251124` tool is rejected. Move to the `computer_toolset_20260801` toolset, and update your agent loop as part of the move.
- **MCP connector server names:** some names are rejected. `localhost:8080` fails because of its colon. Rename any server that the API refuses.

Both fixes can alter your tools, so apply them in new conversations to avoid the "bound to a different conversation" error on earlier thinking blocks.